**Q: I figured a typo in `deniedPluginMcpServers` would simply be ignored. What does Claude Desktop on 3P really do in Code sessions if the value is malformed?**

It isn't ignored. Normally the app copies your entries into a `deniedMcpServers` list in the Claude Code managed policy that it supplies to Code sessions. When the value of `deniedPluginMcpServers` is not a list, or it holds an entry that the app can't read, the app instead sets a `deniedMcpServers` list whose one entry is `*`. That pattern matches every URL, so one unreadable entry turns a narrow deny list into a match-everything one.

Confirm that the value is a list and that every entry is valid. An unset key or an empty list behaves differently: the app sets no `deniedMcpServers` list.